**`checker`, `language`, and `color` in Claude Code's `spellcheck` setting**

`checker`, `language`, and `color` are optional fields that sit beside `enabled` in Claude Code's `spellcheck` setting, which underlines misspelled words in the prompt input. `checker` picks the program (`aspell`, `hunspell`, or `ispell`), `language` picks the dictionary, and `color` picks the underline color.

```json
{
  "spellcheck": {
    "enabled": true,
    "checker": "hunspell",
    "language": "en_GB",
    "color": "yellow"
  }
}
```

This example runs hunspell with its `en_GB` dictionary and draws yellow underlines.